# Troubleshooting Claude Tag in a channel

These entries cover Claude Tag, which lets Team and Enterprise accounts add Claude to channels in a workspace like Slack.

**"I explain the same preference in every request."**
Ask Claude to remember it. As it follows a channel, Claude can retain important details and save instructions. A message such as "Remember for this channel: include links directly to the source information in the event spreadsheet when answering questions" is enough for Claude to save the rule, which spares you from restating it.

**"A saved instruction is out of date, and someone else wrote it."**
You can fix it yourself. Claude's memory, the details and instructions that it has kept, can be read and updated by anyone who tags Claude in the channel. Read what is saved, then give the correction.

**"We revised our checklist. Does Claude need to hear about it?"**
Not if Claude was directed to the document. Style guides, checklists and similar documents can be given to Claude for cross-referencing, and by default it stays current when the checklist is updated later.

**"Claude isn't drawing on a discussion from another channel."**
Look at the kind of conversation it was. For another public channel, Claude can be given access to its information and data, so check whether that access was granted. For a private channel or a direct message (DM), this is expected: those stay private.

**"Claude asked for permission again before replying as me."**
This is how it is meant to work. Claude can access your individual tools and respond on your behalf when it makes sense, and it asks for permission each time.